A SKILL.md file is the Claude Code team's recommended way to improve the verification step of a loop, the stage where Claude checks its work. The user encodes the steps they would otherwise perform manually, so that Claude can check more of its own work end-to-end. The team says this should include tools or connectors that let Claude see, measure or interact with the result, and that the more quantitative the checks are, the easier it is for Claude to self-verify.